Option A in the `/demand-received` skill, from the litigation-legal plugin in Anthropic's claude-for-legal repository, is a substantive response to an inbound demand letter. The skill says it fits when the sender's demand has merit or is at least debatable, since a reasoned reply protects the record. Its tradeoff is that the company becomes committed to a position in writing. As the next step, the work moves to `/demand-intake` with fields pre-populated for a counter-response letter.